Wanting the same certificate authority (CA) behind every cluster that hosts a Claude Enterprise MCP tunnel rules out one setup method straight away. Sharing a CA among clusters is something a setup token doesn't permit. What remains is the approach called your own certificates, in which your team creates the CA and a person with the Owner or Primary Owner role adds it in claude.ai. A shared CA is one of the four reasons to pick that approach.